**`cma-server-admin` and the old `find-message` command**

`cma-server-admin` is the admin command-line tool to use with self-hosted Claude Managed Agents 0.20.0, and you take it from the new release's archive. Each release comes as a `.tar.gz` file. The `find-message` command of the old admin CLI fails against 0.20.0, so scripts and procedures that call it need to switch to the `cma-server-admin` that ships in the new archive.